**Stopping Claude's legacy memory temporarily or for good**

Someone who wants Claude to stop remembering for a while, without losing what is stored, needs a different option from someone who wants everything erased. In the legacy memory experience, still used by a few Team and Enterprise organizations, clicking the memory toggle off presents both. The temporary choice retains existing memory unused, makes no new memories, and leaves chats from that period unsummarized even after memory returns; it is called "Pause memory." The irreversible choice wipes every memory, including those of projects, so re-enabling begins with nothing; it is called "Reset memory."